The shift supervisor at a regional helpline worries that adding a chat app would leave her staff juggling another login and another window during difficult conversations. She asks how a larger hotline handled both ends of the exchange.

RAINN, the Rape, Abuse & Incest National Network, built its Signal integration with Claude Code so that each side stays in a familiar place. CTO William Bondurant told Anthropic that survivors simply message on Signal and can find RAINN there the same way they would find anyone else on the app. For staff, the message comes into the same victim services console that support specialists already use. They are not logged into Signal and are not switching between tools. "The conversation just shows up where they work," he said. Bondurant described the result as end-to-end encrypted, with no survivor PII (personally identifiable information) retained in RAINN's system and no break in anonymity.